**A length meter for drafts, and its data retention status**

Novelists using a fiction-editing app paste in whole chapters, and the developer wants a meter showing how much of a prompt budget each chapter takes before it goes to Claude Sonnet 5.6 on the Claude API.

Token counting supplies the number. The Python SDK call returns an estimated `input_tokens` total at no charge, within requests-per-minute limits set by usage tier:

```python
import anthropic

client = anthropic.Anthropic()

response = client.messages.count_tokens(
    model="claude-sonnet-5-6",
    messages=[{"role": "user", "content": "Give line edits for this chapter: ..."}],
)

print(response.json())
```

The chapter text is sent to `/v1/messages/count_tokens`, an endpoint with its own data handling status. It is eligible for zero data retention (ZDR), with one condition: restrictions apply to Covered Models, a category of models that Anthropic defines. An accurate description of the feature carries both halves, the ZDR eligibility and the Covered Models restriction.